# Postmortem exercise: a queue position that stopped cache reads on Claude Sonnet 5.5

This hypothetical incident shows how a small prompt edit affects prompt caching on the Claude API.

**Summary.** A support agent on Claude Sonnet 5.5 used the 5-minute cache. A release began each system prompt with the ticket's place in the queue, for example `Queue position: 7`. The number changed on every request, and input spending rose.

**Detection.** After the release, the team looked at cache reads and saw that they had dropped. Cache diagnostics, which shows where a prefix diverged, pointed to the start of the system prompt.

**Cause.** The cache matches the request's prefix byte for byte, in a fixed order: tools first, the system prompt next, messages last. A difference at any point invalidates all content after it, and that content is written again instead of read. The changing number came before the instructions and the whole conversation, so every request rewrote them. Anthropic observed the same effect with a 25-token status line at the front of a system prompt.

**Impact.** A 5-minute cache write is billed at 1.25x the input price. Claude Sonnet 5.5 reads the cache at 0.05x, so at list prices each rewritten token cost 25 times what a read would have cost. The ratio depends on the model: 25 on Claude Opus 5.5, 12.5 on Claude Haiku 5.5, and 50 on Claude Fable 5.2.

**Fix.**

- The queue position now closes the newest user turn, after the last cache breakpoint.
- Earlier turns are resent unchanged. A turn that went out with `Queue position: 7` keeps that line, even though the number is stale, because removing it would alter the prefix.